A high school biology teacher asks Claude for study cards on cell division. The next week she needs genetics, and her colleague in history wants cards too. Each request yields one deck on one subject, and she has to start over every time.

Anthropic used almost exactly this case in its June 25, 2025 announcement of AI-powered Claude artifacts, the apps, tools and games that Claude builds from a user's description. Rather than asking Claude for a set of flashcards on one topic, the teacher can ask Claude to build a flashcard app that lets its users pick their own topic and generate their own cards. Embedding AI capabilities in an artifact was in beta at the time of the announcement. The result replaces a single-use artifact with an interactive app that she can use and share more broadly.